The `MEDIA_DATA_` message types are the five values in the Zoom RTMS enum `RTMS_MESSAGE_TYPE` that carry media, and all of them travel from server to client. `MEDIA_DATA_AUDIO` is 14, `MEDIA_DATA_VIDEO` is 15, `MEDIA_DATA_SHARE` is 16 and holds screen share data, `MEDIA_DATA_TRANSCRIPT` is 17, and `MEDIA_DATA_CHAT` is 18. The RTMS data-types reference in the partner-built Zoom plugin for Claude lists these numbers.